**Q: When an MCP transport change is accepted, how does it get rolled out to the SDKs without every language going its own way?**

Two Model Context Protocol working groups coordinate on it. When a transport SEP lands (SEPs are the proposals through which MCP protocol changes are made), the MCP SDK Working Group works with the Transports Working Group on rollout sequencing.

The groups are linked this way because transport implementations are a substantial part of every MCP SDK. The SDK Working Group's role is on the implementation side: it implements accepted SEPs across the official SDKs and does not own the specification sections that describe the transports.